If a WAF (web application firewall) or CDN rule is stopping Claude from connecting to your MCP server, there are two ways to clear it. One is to change the rule so that it no longer applies to your MCP and OAuth paths. The other is to permit traffic by origin: look up the current addresses on the IP address reference page and allowlist Anthropic's published outbound IP range in your WAF or CDN settings.